Zero data retention (ZDR) marks an outer limit for Access Transparency, the Claude Platform feature that reports Anthropic employees' views of customer content through the Compliance API. Whatever ZDR leaves uncovered, Access Transparency leaves uncovered too. Examples of APIs, features and products excluded on this basis are the Files API, Anthropic-hosted stateful applications and the Message Batches API.